A learner with an hour and a half to spend can complete Claude Academy's starter course on Anthropic's agentic coding tool. That 1.5-hour course is organized as twelve lessons plus one quiz. Its title is Claude Code 101, and it introduces Claude Code, the tool that lives in the developer's terminal.